**Q: The Claude Code extension restarted in VS Code, and now I get a "still open somewhere else" notice. I swear nothing else is open!**

You may well be right. A Claude process left over from an extension restart can be the cause. Claude Code 2.1.307 (October 21, 2026) changed the VS Code extension's "still open somewhere else" notice so that it also covers such a leftover process. That process usually ends on its own within about 10 minutes, so waiting is a reasonable first step when the notice follows a restart. Treat the 10 minutes as typical rather than guaranteed, and remember that a leftover process is just one of the situations that the notice covers.